Getting started on a TypeScript project that builds AI agents with Claude Code's capabilities begins with an install from npm. The developer runs the following command:

```sh
npm install @anthropic-ai/claude-agent-sdk
```

What this brings in is the TypeScript edition of Anthropic's Claude Agent SDK, which npm lists under the scoped name `@anthropic-ai/claude-agent-sdk`.